**Highlighting parts of an image for Claude**

Highlighting marks specific parts of an image so that a text question can refer to them. The Claude Cookbook's vision best-practices notebook (May 8, 2024), coded for `claude-opus-5-5` with the Anthropic Python SDK, sent a table image with the short question below. Claude identified two North America net sales figures, $352,828 and $315,880, and gave the difference as $36,948.

```python
import base64

with open("../images/best_practices/table.png", "rb") as f:
    data = base64.b64encode(f.read()).decode("utf-8")

content = [
    {
        "type": "image",
        "source": {"type": "base64", "media_type": "image/png", "data": data},
    },
    {"type": "text", "text": "What’s the difference between these two numbers?"},
]
```